A charity's volunteer-coordination app counts the Slack channels where Claude is set up, and the total looks too low. The loop contains a familiar shortcut: if a response holds fewer items than requested, assume there is nothing left.

That shortcut is wrong for the Claude Tag API, the beta that lets Claude Enterprise organizations manage Claude Tag in Slack. A page of channels may contain fewer channels than `limit`, or even zero, while more pages are still waiting. With `limit` at 50, a response with 12 channels or an empty one says nothing about whether the list is finished.

The reliable signal is the cursor in `next_page`. As long as it has a value, the app passes it unchanged as `page` and fetches again. It stops only on a response with `"next_page": null`.